**Empty transcripts after the first microphone chunk**

When the first browser microphone chunk sent to Zoom Scribe transcribes fine and everything from chunk 2 onward comes back empty, the Zoom plugin's Scribe runbook blames a recorder/container boundary issue. The fix is to restart the recorder for each chunk, so each blob that gets uploaded is a complete file on its own. The runbook ties this advice to one browser call in particular, warning that later chunks from `MediaRecorder.start(timeslice)` will not always be independently transcribable.